**Add a Telemetry Destination Workspace and archived workspaces**

Add a Telemetry Destination Workspace, the Claude API endpoint at `POST /v1/organizations/telemetry_destinations/{destination_id}/workspaces/{workspace_id}`, cannot add an archived workspace that is not yet on the destination's workspace list. The restriction has two conditions that must both hold: the workspace is archived, and it has no entry on that list so far. A new entry cannot be created for such a workspace.